**Q: Porting a Managed Agents self-hosted sandbox to Claude Models on Google Cloud (Anthropic managed). I expected to reuse the same prebuilt worker and credentials. What changes for custom tools?**

Both of those change. On Claude Models on Google Cloud (Anthropic managed), you write the Claude Managed Agents worker yourself, and it authenticates with Google Cloud credentials instead of the environment key that authorizes posting results elsewhere.

The event exchange for custom tools, the tools your own code runs, keeps its shape. The agent emits `agent.custom_tool_use` and waits, and your worker sends each tool's output back as a `user.custom_tool_result` event. Since this is a worker of your own, also have it act on each custom tool call's permission outcome, which the SDK worker does in certain SDK versions. Custom tools in self-hosted sandboxes are a beta feature.